The marketing lead at a small regional bakery chain has a list of ideas her team dropped because each would have cost too much to film. She assumes an AI video tool would mainly make her existing projects faster, and wonders whether it changes anything about the dropped list.

Anthropic's case study on Runway argues that speed is only part of what Runway Agent, Runway's Claude-powered agent for creative work, changes. Because a finished piece costs far less to produce with it, teams can take on creative work that was out of reach before. The case study describes the earlier pattern: even skilled teams often made one hero asset and stopped when the budget ran out, before reaching new sizes, languages or markets. Lower production cost is what puts shelved projects like hers back within range.